Veterinarians using a clinic reference app type drug names, breed terms, and shorthand that ordinary search handles badly. The app already answers questions with Claude, and its developer now has to pick a vendor to turn the reference texts into vectors. Anthropic offers no embedding model, so the decision is among outside embeddings providers, and three factors help with it.

First comes dataset size and domain specificity: how large the model's training dataset is and how relevant it is to veterinary text. Larger or more domain-specific data generally yields better in-domain embeddings.

Second is inference performance, meaning embedding lookup speed and end-to-end latency. It carries particular weight in large-scale production deployments, which would apply if the app spreads to many clinics.

Third is customization: options to continue training on private data or to specialize a model for a very specific domain. This can improve performance on unique vocabularies like clinical shorthand.